**Memory stores in self-hosted sandboxes**

Memory stores can be attached to Claude Managed Agents sessions that run in a self-hosted sandbox, as of August 19, 2026. The Python, TypeScript, and Go SDK workers handle the transfer in both directions. A worker downloads each attached store into the sandbox at the store's `mount_path`, and it syncs the agent's changes back to the store.